**What ground does `/market-trends` cover? (claude-agent-sdk-demos, research-agent)**

Seven areas. The `/market-trends` slash command in the research-agent demo of Anthropic's anthropics/claude-agent-sdk-demos repository organizes its research under what it calls a Trend Analysis Framework, numbered in this order:

1. Current State of the Market
2. Emerging Trends
3. Technology Trends
4. Consumer/Business Behavior
5. Regulatory and Policy
6. Investment and Funding
7. Expert Predictions

Each part comes with its own short list of points to investigate for the industry or domain that you name when running the command. The full framework is written out in `research-agent/.claude/commands/market-trends.md`.